The subject check is required for every connection type in Claude Tag's Federated agent access. The subject is the part of the identity token that names your organization. Tokens for all Claude Tag organizations come from the same issuer, and all organizations' AWS tokens share the same audience. As a result, the signature, issuer, audience, and expiry checks can all pass for a token that belongs to someone else.